**`Client` and `StdioClientTransport` in an MCP smoke test**

`Client` comes from `@modelcontextprotocol/client`, while `StdioClientTransport` and `getDefaultEnvironment` come from `@modelcontextprotocol/client/stdio`. Together they form the smoke-test client for a stdio server built with v2 of the MCP TypeScript SDK. The script first creates the client with a name and version, then connects it to a transport that runs the built server with `node`.

```typescript
import { Client } from "@modelcontextprotocol/client";
import { getDefaultEnvironment, StdioClientTransport } from "@modelcontextprotocol/client/stdio";

const client = new Client({ name: "smoke-test", version: "1.0.0" });
await client.connect(
  new StdioClientTransport({
    command: "node",
    args: ["dist/index.js"],
    env: { ...getDefaultEnvironment(), EXAMPLE_API_KEY: process.env.EXAMPLE_API_KEY ?? "" }
  })
);
```